**Docker Compose MCP tunnel proxy ignoring new certificate files**

On a Docker Compose install of a Claude Enterprise MCP tunnel, certificate files swapped in with `mv` or `install` go unnoticed by the proxy. Recovery means creating both containers again so that they come up with the new files. To avoid that when renewing your own server certificate, overwrite the existing files in `data/` from the deployment directory. Set `/path/to` to the location of the new pair, and use `cp`:

```bash
sudo cp /path/to/tls.key data/tls.key && sudo cp /path/to/tls.crt data/tls.crt
```